**Q: So here's my situation: I'm adding sharing to a Zoom Video SDK app in React Native, and I was going to wire up every share option and assume it all works. Anything I should watch for?**

Some of those options may not be available. The Zoom plugin for Claude, a partner-built plugin in the anthropics/knowledge-work-plugins repository, says in its React Native Video SDK troubleshooting notes that the crawled React Native share docs carry explicit "not supported" caveats for some share paths and features. The notes recommend gating share features by runtime capability checks, meaning the running app tests whether a feature is supported before offering it. They also recommend providing a fallback UI for the cases where it is not.